One milestone in the Inspector V2 Working Group charter depends on another group's timetable. The Model Context Protocol community's TypeScript SDK Working Group has to deliver first, so the charter lists the work item as blocked, with Bob Dickinson as owner and the end of Q3 as the target. The milestone is Inspector Core, the code shared by the Web, CLI and TUI Inspectors, running on MCP TypeScript SDK V2.